The iOS reference map of the Zoom Virtual Agent skill is a file in the partner-built Zoom plugin, part of Anthropic's knowledge-work-plugins GitHub repository. Under the heading "Core Docs" it lists four Zoom developer pages:

- Get started: https://developers.zoom.us/docs/virtual-agent/ios/get-started/
- Integration scenarios: https://developers.zoom.us/docs/virtual-agent/ios/integration-scenarios/
- JavaScript events: https://developers.zoom.us/docs/virtual-agent/ios/javascript-events/
- Resources: https://developers.zoom.us/docs/virtual-agent/ios/resources/

All four addresses share the prefix developers.zoom.us/docs/virtual-agent/ios/.